A developer at a logistics company maintains an old in-house SOAP service and a PostgreSQL database. No catalogue of ready-made integrations will contain them, yet his colleagues want Claude to use both.

AnythingMCP, a Claude marketplace plugin, lets users bring their own API. The user pastes one of five things: an OpenAPI/Swagger URL, a WSDL, a GraphQL endpoint, a Postman collection or a database connection string. AnythingMCP then generates the tools, schemas and auth, producing MCP tools, which are tools Claude can use. It works with REST, SOAP, GraphQL, PostgreSQL, MySQL and SQL Server. For his case, the developer would paste the service's WSDL for the SOAP system and a connection string for the PostgreSQL database, and he would not write a connector for either.